**Where Claude finds inputs and saves a design-doc draft**

Three outputs come back when Claude Cowork drafts a design doc: the draft itself, an alternatives table and a diagram. All three land in the location that supplied the inputs. Those inputs are the team's RFC template (its outline for design proposals), any notes or one-pager, related earlier RFCs and the architecture diagram for the service. Gathering them in one folder and pointing Claude at it is called setting the working folder.